**I'm new to this. If I link my ticket system, what does `/standup` from Anthropic's Engineering plugin take from it?**

The skill refers to a ticket system as a project tracker, and it gives Claude two instructions for when that connector is available. One is to pull tickets that moved to "in progress" or "done". The other is to show upcoming sprint items. So the tracker contributes both recent status changes and a view of work that lies ahead. The `/standup` skill belongs to the Engineering plugin in Anthropic's `knowledge-work-plugins` GitHub repository, and these two steps are conditional on the project tracker being connected.